`web_search` and `web_fetch` are the web tools in the Claude Managed Agents built-in toolset, `agent_toolset_20260401`. An agent whose job reads live web data, such as current prices, needs both set to `enabled: true`. In the Python SDK, the switches go in `configs` within the `tools` list of `client.beta.agents.create`. Under `limited` environment networking, the sites must also be listed in `allowed_hosts`.

```python
{
    "type": "agent_toolset_20260401",
    "default_config": {"permission_policy": {"type": "auto"}},
    "configs": [
        {"name": "web_fetch", "enabled": True},
        {"name": "web_search", "enabled": True},
    ],
}
```